Two colleagues run the same inventory script against the Claude API with Claude Sonnet 5.5. The script rewords an earlier user message, then resends Claude's previous reply along with tool results. On Hana's recently opened account it fails with a 400 error. On Olu's long-standing account that error doesn't appear, and they suspect a setup mistake.

Account age explains the difference. On Claude Sonnet 5.5, each thinking block (Claude's reasoning under extended thinking) is bound to the conversation prefix behind it: the system prompt, the `tools` array and all earlier messages. Accounts created on or after August 31, 2026 receive a 400 by default when a thinking block is replayed after any of these changed. Older accounts get the enforcement only by opting in, with the `thinking-binding-controls-2026-08-01` beta header and `thinking.block_binding.prefix_mismatch_behavior` set to `"error"` or `"drop_block"`.

The lasting fix is for the script to stop editing earlier turns.